**Troubleshooting: Claude Agent SDK state disappears after a container restart**

*Symptom.* An agent built with the Claude Agent SDK runs in a container. After a restart, a scale-down, or a move to another node, earlier session transcripts are gone, `CLAUDE.md` memory files are missing, or files that the agent produced cannot be found.

*Cause.* By default, all three kinds of state are written to the container's own filesystem, and none of them outlives those events.

*Where each kind of state was stored.*

| Missing item | Default location | If `CLAUDE_CONFIG_DIR` is set |
| - | - | - |
| Session transcripts | `~/.claude/projects/` | `projects/` under that directory |
| User-tier `CLAUDE.md` | `~/.claude/CLAUDE.md` | `CLAUDE.md` under that directory |
| Project-tier `CLAUDE.md` | The session's working directory | The session's working directory |
| Working-directory artifacts | The session's working directory | The session's working directory |

When inspecting a running container, check whether the `CLAUDE_CONFIG_DIR` environment variable is set before looking in `~/.claude/`, since it changes where transcripts and the user-tier memory file are kept.

*Fix.* The remedy has two parts.

1. For transcripts, configure a `SessionStore` adapter, the Agent SDK mechanism for persisting session transcripts across hosts.
2. For `CLAUDE.md` memory files and other working-directory artifacts, arrange separate storage, such as a mounted volume or a sync to an object store.

*If only transcripts come back.* A deployment that has a `SessionStore` adapter and nothing else has completed the first part only. The memory files and artifacts still need the storage strategy from the second part.